Keeping all default private ranges reachable while also permitting loopback for a local test takes four CIDR entries. The first three must be spelled out because a custom allowlist replaces the RFC1918 default of the MCP tunnel proxy, and the fourth belongs only in local testing. For MCP tunnels on Claude Platform, which are in research preview, the entries go under `upstream.allowed_ips` in the proxy's file `config/mcp-proxy.yaml`:

```yaml
upstream:
  allowed_ips:
    - 10.0.0.0/8
    - 172.16.0.0/12
    - 192.168.0.0/16
    - 127.0.0.0/8       # loopback, for local testing only
```